**`src/anthropic/_vendor/` in anthropic-sdk-python**

`src/anthropic/_vendor/` holds the vendored code of anthropic-sdk-python, meaning packages copied into the repository from an upstream project. The repository's CLAUDE.md tells contributors to re-copy this code from upstream rather than edit it. Every vendored package has a `NOTICE.md` that lists any local changes, and those changes have to be carried over whenever the package is re-copied.